**I saved a transcript of a run I was happy with. Can a Claude Code plugin eval check that new runs are no worse than that one?**

That is the job of the `baseline` grader type in `claude plugin eval`. It has two options. `baseline_file` points to your reference transcript, which must be a `.jsonl` file in the case directory, and `criteria` states what the comparison is about. A judge then evaluates the new run, and the grader passes when the run satisfies the criteria at least as well as the reference does. Matching the reference is enough, and beating it isn't required.

Listed in `case.yaml`, it looks like this:

```yaml
graders:
  - name: matches-reference
    type: baseline
    baseline_file: reference.jsonl
    criteria: Identifies the bug and proposes a working fix.
```